`ANTHROPIC_AWS_API_KEY` ranks fourth of five credential sources checked by the beta SDK client for Claude Platform on AWS. With Python argument names, the order is:

1. `api_key`, sent as an `Authorization: Bearer` header
2. `aws_access_key` plus `aws_secret_key`, using AWS Signature Version 4 (SigV4) signing
3. `aws_profile`, using SigV4 with that named profile
4. `ANTHROPIC_AWS_API_KEY`, sent as an `Authorization: Bearer` header
5. The default AWS credential provider chain, using SigV4

The variable therefore loses to any credential passed at client creation and beats the default chain.